**Our company is invoiced through Anthropic sales, and we also get monthly API credits with our plan. What happens once those credits are used up?**

Your usage past that point is billed as usual. Claude Max, Ultra, and Team plans include monthly credits for the Claude API, which you claim by linking a Claude Console organization to the plan. When that organization is invoiced through Anthropic sales, the monthly credits handle the usage they cover, and anything beyond them is billed the way your organization is normally billed. Keep in mind that monthly API credits can't be used in Claude Code or the Claude apps, and that unused ones expire at the end of each billing cycle.